**Q: When a compaction summary reports a tool by value, is it only ever one of my custom tools? My parser assumes so.**

Your parser needs to accept more. Under the `compact-2026-09-04` beta of the Messages API, a `compaction` block's `tool_changes` can include a `tool_addition` whose `tool` is a `tool_definition`. Its `definition` field is a `BetaResponseToolUnion`, which can be a custom tool or a bash, code execution, browser toolset, computer use, computer toolset, memory, text editor, web search, web fetch, advisor, tool search (BM25 or regex), MCP toolset or wait tool definition. Several of these come in more than one dated version.

The `definition` is the tool's definition as it was sent, in the form of a `tools` entry but without `cache_control`. Send it back unchanged with the block.